**Three tickers, about 10 minutes**

About 10 minutes is how long the fan-out to analyst sessions takes for three tickers, the count called "the sweet spot" for the Act 5 live demo. Notes seeded beforehand add a useful moment there: the coordinating head of research consults memory before anything else and sends out analysts only for the gaps. Earlier, in Act 3, the waiting time is filled by starting an unseeded ticker like MU or AVGO and touring the already finished seeded session. Both suggestions appear in the presenter notes of Anthropic's Research Desk workshop in anthropics/cwc-workshops.